**Sandboxing `claude remote-control` sessions**

Sandboxing for sessions run through `claude remote-control` is configured in Claude Code's settings, under `sandbox.enabled`. With that set, the command needs no sandbox flag:

```bash
claude remote-control
```

A script that exits with an error after an update may still be passing one of two old flags. Claude Code 2.1.300 (October 14, 2026) took them away because they did nothing, and it made the command reject them. The removed flags were `--sandbox` and `--no-sandbox`.